**Worked example: from captures to a shareable result for an MCP-connected agent**

A team runs an agent on Claude Fable 5.1 through the first-party Claude API, with an MCP server attached. The model uses preserved thinking, meaning that edits to earlier turns invalidate signed `thinking` blocks, and the team wants to learn which edits its harness makes.

**Capture.** The request bodies contain the MCP server's `authorization_token`. Because the check includes the connector's tools in its comparison, replays send this token unchanged. The team therefore records with a test-scoped token and plans a rotation afterwards. It saves twenty conversations, inside the sufficient range of ten to thirty, each as a `.jsonl` file holding one body per line.

**Diff.** The script `prefix_diff.py` compares consecutive requests and prints attribution lines like this one:

```text
tools: lookup_order description changed at char 23: "...order by id." -> "...order by id. Today is 2026-09-02."
```

Such lines quote the changed content, so the team does not share this output.

**Replay.** The same twenty files serve as the test slice for `drop_block_probe.py`, which replays them to get the API's diagnosis. With `--json`, the results list ids, statuses, entries, headers, digests, token counts and file names, but no message content.

**Share.** An engineer searches the JSON for part of the API key, finds nothing, and forwards it. A colleague notices that one validation error shows only its type and field path. The probe trims such errors deliberately, as validation messages can echo request values, and prints the full wording on the terminal. The conversation check's own 400s appear as a reconstruction (block path, fixed clause, first-changed-message diagnostic), never as the server's line.